**`modelOverrides` for a custom model ID in Claude Code**

`modelOverrides` is a Claude Code setting that maps a custom model ID, such as an LLM gateway alias chosen on purpose, to a model Claude Code recognizes. In a settings file, the key is an Anthropic model ID and the value is the custom ID. A family alias such as `opus` should not be used as the key.

```json
{
  "modelOverrides": {
    "claude-opus-4-6": "my-proxy-model"
  }
}
```

With this entry, Claude Code treats `my-proxy-model` as `claude-opus-4-6` and stops writing the `[claude-code:unrecognized_model]` line.